The setting is in the request body, but the error won't stop asking for a header. A Python developer building a hiking route recommender on `claude-haiku-5-5` added `thinking.block_binding.prefix_mismatch_behavior` through Anthropic's SDK, hoping to get past the 400 error about a thinking block "bound to a different conversation".

That parameter decides what the Claude API does with thinking blocks whose earlier content changed, and it depends on the beta header `anthropic-beta: thinking-binding-controls-2026-08-01`. In the SDK, the way to send it is to call the beta Messages method and pass the beta `thinking-binding-controls-2026-08-01`, alongside `thinking.type` set to `"adaptive"` and the value `"drop_block"`.

An error that still requests the header has one meaning: the header didn't arrive at the API. The developer should confirm that the call uses the beta Messages method and that the beta name is passed exactly as written.